A product manager at a logistics software firm wants a sign-up page, a short film and a long downloadable guide ready for a launch, and his director asks how much lead time to give the team.

Anthropic's marketing plugin, published in anthropics/knowledge-work-plugins, includes a `campaign-plan` skill whose production timeline benchmarks cover these larger assets. A landing page is put at 5-7 business days, spent on copy, design, development and QA (quality assurance testing). Video content is put at 2-4 weeks for script, production and editing. An ebook or whitepaper is also put at 2-4 weeks, for outline, draft, design and review.

Since the skill builds a content calendar by working backward from fixed dates such as a launch, the video and the whitepaper have to begin earliest. The landing page can start later.